**Our file uploads mount fine in Claude Managed Agents. Is there an equivalent mechanism for a whole GitHub repository, or do files get special treatment? I'm on the Ruby SDK.**

Repositories use the same mechanism as files. A session resource is something mounted into a session, and a GitHub repository is a resource whose `type` is `"github_repository"`. List it in the `resources:` array that you pass to `client.beta.sessions.create`, the same array where a `"file"` entry would go. Managed Agents calls sit under the Ruby SDK's `client.beta` namespace, and the session needs an agent that already exists.

```ruby
session = client.beta.sessions.create(
  agent: agent.id,
  environment_id: environment.id,
  async_tools: {type: "enabled"},
  resources: [
    {
      type: "github_repository",
      url: "https://github.com/org/repo",
      mount_path: "/workspace/repo",
      authorization_token: "ghp_your_github_token"
    }
  ]
)
```